An export coordinator prepares quotes for buyers in the United States, the United Kingdom and the eurozone, and wants each date and price written consistently for its audience. The international considerations in `REFERENCE.md`, the sample brand guide for the fictional Acme Corporation in the applying-brand-guidelines custom skill of Anthropic's claude-cookbooks repository, give a set of formats. US dates are Month DD, YYYY, as in January 15, 2025. UK dates are DD Month YYYY, as in 15 January 2025. The ISO form is YYYY-MM-DD, as in 2025-01-15. Currency display is $1,234.56 for USD, €1.234,56 for EUR and £1,234.56 for GBP. The euro format swaps the separators, with a period for thousands and a comma for decimals, while the dollar and pound formats differ from each other only in the symbol.